**I saved a real Managed Agents webhook request yesterday and replayed it against my handler this morning. `unwrap()` refused it. Bug?**

That's expected. `client.beta.webhooks.unwrap()` does three things with a Managed Agents webhook delivery: it verifies the signature, it rejects payloads more than about 5 minutes old, and it returns the parsed event. A request captured yesterday is far past that age limit, even with its body and headers intact.

Keep using `unwrap()` and don't swap in hand-rolled verification to get around the limit. It needs the raw request body and the untouched headers, and it reads the `whsec_` secret from `ANTHROPIC_WEBHOOK_SIGNING_KEY`. In languages other than Python, look up the SDK's `beta.webhooks.unwrap` binding.